**Content capture is not a full record of typed messages**

An organization that needs to keep everything its users type into Claude Desktop on third-party (3P) should not depend only on the content capture feature (`otlpContentCapture`) of the OpenTelemetry export. Certain messages reach Claude without a matching record arriving at the collector. Updating to version 5.11492.5 or later narrows the gap, because those releases report more of the affected messages. The record that goes missing in these cases is the `user_prompt` event.